If your text uses a unique vocabulary, check whether an embeddings vendor allows continued training on private data or specialization for a narrow domain; that criterion is customization. When the system will run at large scale in production, lookup speed and end-to-end latency deserve particular weight, and these fall under inference performance. For strong results inside one domain, look at the size and relevance of the training data, the factor called dataset size and domain specificity. These are the criteria Anthropic suggests for comparing embeddings providers.